Back from a trade show, a startup founder who does his own selling has a stack of new contacts and little time to write. He wants follow-up emails, and for the best leads he wants a series of several messages.

The `ecosystem-informed-outreach-writer` skill in the Crossbeam Skills plugin, listed in the Claude marketplace, covers this job. The listing says it drafts "rep-quality outbound emails" as well as sequences of 1, 3 or 7 emails, for any sales, partnerships or GTM (go-to-market) motion. The motions it names include cold, warm/intent, re-engagement, expansion, event follow-up, referral and partner angle. The founder's case is event follow-up, and a 3- or 7-email sequence fits the leads that deserve more than one message. When he later writes to contacts who have gone quiet, re-engagement is the matching motion.